**So Mutiny just swapped in a better Claude model and its designs improved?**

It took more than a model swap, according to Anthropic's case study. To reach an agent that could, in CTO Nikhil Mathew's words, "produce a wide range of well designed outputs on the first try," Mutiny rebuilt its core creation experience around an LLM-native data model. The team aligned that rebuild with coding principles and frameworks that Claude performs well on, such as Tailwind. The purpose was to let the agent make visual decisions independently when it builds sales assets.